`direct` and `scim` are the two values of `source_type`, which each Claude Enterprise group carries in Admin API responses. A group marked `direct` was created in claude.ai. A group marked `scim` was provisioned by the organization's identity provider. Groups are the objects that connect members to custom roles, and this field records where each one originated.